**What decides which AI features an embedded Zoom meeting has**

Whether an embedded Zoom meeting offers Smart Summary, Smart Recording or Query is decided by account and meeting settings. An app therefore cannot assume that a given feature is present in a meeting. The Zoom plugin for Claude, found in the `anthropics/knowledge-work-plugins` repository, describes this in its meeting-sdk reference with the note "Features depend on account/meeting settings". It lists the behavior as the "Settings-dependent" limitation of AI Companion in the Zoom Meeting SDK.